**I always send `multi_file_format=zip` when downloading Code Artifact versions from the Compliance API, so every response should be an archive. Why does my unzip step sometimes fail?**

The parameter doesn't guarantee an archive. On the Download Code Artifact Version Content endpoint, `multi_file_format=zip` requests a ZIP for versions that can't be returned as a single file, and any other version can still arrive as one plain file.

Before unzipping, look at the file name in the `Content-Disposition` response header. If it ends in `.zip`, you have an archive, named `{artifact_id}-{version_id}.zip`. Otherwise the name is `{artifact_id}-{version_id}.txt`, whatever the content actually is. A second cause is a download that stopped early after the `200` was sent, so treat an archive that can't be opened as incomplete.